The WorkOS setup flow, found in Claude's Identity and access settings, supplies the values needed to configure single sign-on (SSO) with Microsoft Entra ID: the Entity ID, the Reply URL (also called the ACS URL), and the SCIM credentials used for provisioning. Team and Enterprise plans open it at claude.ai/admin-settings/identity, and Console organizations open it at platform.claude.com/settings/identity. These values are not obtained by contacting Support.